**`between_tools` takes `type` and nothing else on Claude Sonnet 5.5**

`between_tools` is the `thinking` type that runs Claude Sonnet 5.5 with no up-front thinking. With it, the `thinking` object may hold only `type`:

```text
thinking: {"type": "between_tools"}
```

Adding `display`, or any other field, makes the request return a 400 error. Nothing is lost by omitting `display`, because the progress-update blocks (the `thinking` blocks holding the model's notes between tool calls) already carry their summaries under `between_tools`.